The Commercial Terms of Service, the Service Specific Terms, and the Internal use only terms are examples of the agreement an organization has with Anthropic. That agreement is what governs use of the beta that provides Zero Data Retention, with a customer-owned bucket, to eligible organizations on Claude's most capable models. The beta's name is Enterprise Frontier Safeguards (EFS).